A scope-limiting paragraph in the system prompt steers Claude Sonnet 5.5 toward only the code changes that were explicitly requested:

```text
When the work the user asked for is done and checked, stop and report. Don't add features, tests, files, docs, or refactors that weren't asked for. If you think one would help, mention it at the end instead of doing it.
```

At the `xhigh` and `max` effort levels, this paragraph reduces unrequested additions such as tests and documentation, and it makes changes smaller overall.